**Cache read pricing on Claude Fable 5.1**

Cache reads on Claude Fable 5.1 cost $0.25 USD per million tokens, which is 2.5 percent of that model's input price. The figure is specific to Claude Fable 5.1, since cache read prices on the Claude API differ by model. It bears on compaction, the shortening of a long conversation history: compacting early to save cost can be the wrong trade-off between cost and intelligence. Experiment with later compaction points before settling on one.